The Claude 4 Invite Sweepstakes was a referral promotion run by Anthropic, PBC, in which Claude.ai users earned entries into a prize drawing by inviting new people to Claude.ai. Its entry period opened on May 22, 2025 at 9am ET and ran through June 4, 2025 at 9am ET. No purchase was necessary to enter or to win.